**I manage six reps and every territory deck looks different. One rep has a Claude skill that nails it. Can the others use it?**

On Claude Team and Enterprise plans, yes, unless skill sharing is off for your organization. A skill is a saved set of instructions for one task, so it packages that rep's process. Once the rep shares it with the team, the others can run it on their own territories and get decks in the same format.

Sharing alone doesn't make the skill ready for everyone. Each person has to turn the shared skill on before the first use.